A new engineer inherits a Claude-powered knitting-pattern explainer and needs to know what round 3 of its tuning changed, how it scored, and what the assistant said on one failing case.

If the team followed eval hill-climbing (changing the app one round at a time and re-scoring it on a fixed eval, as in `/claude-api hillclimb`), all of this sits in the round's `vN/` directory, here `v3/`:

```
v3/change.patch              the round's diff
v3/skill.md                  full copy of the artifact after the change
v3/results.jsonl             per-case results
v3/summary.json              the aggregate
v3/traces/<id>_rep<k>.json   one transcript per case and rep
```

The artifact is whatever is being iterated on, such as a system prompt or skill file, and `skill.md` is one example of its name. A rep is one repeat of a case, so the engineer finds the failing conversation by its case id and rep number.